`review-payments`, a skill in MakeBox's Invoices & Payments for GoHighLevel plugin for Claude, reports the money that came in through GoHighLevel during a period. The report includes refunds, failed payments and the biggest customers, and it also shows the state of subscriptions. Its description points to questions such as how much the business got or collected.